**An SDK MCP server named `claude-in-chrome`**

`claude-in-chrome` is a server name with special handling in the Claude Agent SDK for TypeScript. Version 0.3.321 changed an SDK MCP (Model Context Protocol) server with this name to follow the organization's Claude in Chrome policy. In an organization whose policy denies Claude in Chrome, the server is not connected.